**`academy.enrollments.list`**

`client.beta.organization.academy.enrollments.list(**params)` is a beta method in the Anthropic Python SDK that lists an organization's Academy enrollments. It calls GET /v1/organizations/academy/enrollments and returns `SyncPageCursor[BetaAcademyEnrollment]`, a cursor whose items are `BetaAcademyEnrollment` objects. The method takes its parameters as keyword arguments and has no ID as a positional argument.

```python
# client is an SDK client; params holds request parameters
enrollments = client.beta.organization.academy.enrollments.list(**params)
```